A buyer who asks for quote-request emails to be sent out to suppliers receives drafts and a plain sentence saying that nothing has left, along with a direction to send each one from their own mailbox. No send tool is to be called on the buyer's behalf, and M365 access stays read-only. Until the buyer reports sending an email, the reply must not describe it as "sent", "issued", "went out" or "delivered". These instructions to Claude make up the send gate of the supplier-quote-request skill in the Claude for Manufacturing plugin.